The owner of a print shop on Zoho Books wants last month's invoiced sales, her top customers and products, spending by supplier, and jobs ordered but not yet billed.

Anthropic's Small Business plugin assembles these in its report-builder skill from Zoho lists. Invoiced revenue comes from `list_invoices` over a date range, with `response_option=3` for the summed total; `customer_id` gives it by customer and `item_id` by item. Expenses come from `list_expenses` by date range, grouped on `account_name` or, for her supplier view, `vendor_name`. Sales by customer or product come from `list_invoices` grouped by `customer_name` or by line `item_name`. Orders not yet invoiced come from `list_sales_orders`. Zoho Books has no report endpoints, so the report states that these figures were built from lists.